# A pairing session: where does the create call go?

Two engineers are adding user profiles, the records that let Anthropic tell each end customer's Claude API traffic apart, to a contract-drafting product.

**Ines:** My plan is to call `POST /v1/user_profiles` at the top of the request handler, with our account number as `reference_id`. Surely the API hands back the existing record when the number matches.

**Tomas:** It won't. The endpoint isn't idempotent, so each call makes a new user profile. `reference_id` is only our own stable label for the customer, and it doesn't have to be unique.

**Ines:** Then I'll move the call to onboarding.

**Tomas:** That's a common place for it, since the user profile must exist before the first request that carries its ID. Save the opaque `uprof_` ID, send it on every request for that customer, and afterward check that the requests really carry it.

**Ines:** A firm signs up with forty people. Is that forty user profiles?

**Tomas:** One. The firm is the end customer, and its ID goes on requests for anyone who works there. We don't create them per workspace either. A user profile belongs to the whole organization, so the ID works through any of our workspaces, apart from a workspace that has a different user profile attached. That attachment can't be replaced or removed.

**Ines:** What do we gain from all this?

**Tomas:** A narrower scope for safety enforcement. With the IDs on the requests, Anthropic can distinguish the firm's traffic from our own usage and from other customers' traffic. A restriction or ban can then apply to that one user profile instead of our whole organization.